A 54% premium is what Claude Sonnet 5.5 paid on the 5-minute prompt cache, relative to the 1-hour one, when every tenth turn came after a pause in Anthropic's test. With every twentieth turn paused, the costs were roughly level. Token counts put the crossover lower still, at about 1 turn in 30, for both Claude Sonnet 5.5 and Claude Opus 5.5, with other models' prices landing in a similar range. That margin is built into the 1-in-20 rule for buying the 1-hour duration.